**Worked example: three tasks at once in the Claude Code desktop app**

Anthropic's reasoning for its April 14, 2026 redesign of the Claude Code desktop app was that many developers now keep several agentic tasks in flight and act as their orchestrator, checking results, correcting drift and reviewing diffs before shipping. This example follows a developer working that way.

She starts three sessions in three repositories: a refactor, a bug fix and a test-writing pass. All three appear in the sidebar, which lists every active and recent session. Because older sessions are listed too, she groups the sidebar by project. Filters for status, project and environment are also available.

To move around faster, she presses ⌘ + / (Ctrl + / is the alternative) and sees the full list of keyboard shortcuts. The new ones cover switching between sessions, spawning sessions and navigation.

Midway through the refactor she has a question about one of the changes. She opens a side chat with ⌘ + ; (or Ctrl + ;), which branches off the conversation. The side chat pulls context from the main thread, but it adds nothing back to that thread, so her question does not misdirect the refactor.

The bug fix finishes next. She runs its tests in the integrated terminal alongside the session, then opens a file in the in-app file editor, makes a spot edit and saves it, all without going to her own editor. Before continuing, she checks the usage button, which shows her context window and her session usage at a glance.